# Case study: two workers and one response id

A job queue drives a long agent conversation over Message Threads, the Messages API beta (header `message-threads-2026-08-12`) that stores a conversation briefly on the server. Each response `id` can be continued once. In this scenario the queue delivers the same job to two workers, and both send:

```json
"thread": {"type": "continue", "previous_message_id": "<previous response id>"}
```

**While worker A's request is running.** Worker B receives a 400 with `error_code` `thread_continue_in_flight`. It can wait for A's request to finish and then continue from the `id` of A's response. It can also replay, which means sending the full conversation in a new request with `"thread": {"type": "create"}`.

**After worker A's request has finished.** The same body from B now returns a 400 with `thread_already_continued`. The fix is to continue from the latest response `id`. If A crashed and that response was never received, B replays instead.

**A second fault.** Worker B runs an older configuration that omits `fallbacks`, which the create request included. On the Claude API, `fallbacks` goes on every request of a thread or on none; its value may change, but adding or dropping it returns a 400 `thread_fingerprint_mismatch`. The remedy for that code is to keep the thread's fixed fields the same across requests, or to start a new thread.

**What the rejected calls cost.** These three errors, like `thread_not_found` and `thread_unsupported_request`, arrive before the model runs. B's rejected requests used no tokens and did not alter the thread, so A's response remains the place to continue from.